The House style pillar of `/cold-start-interview`, the setup skill in the litigation-legal plugin of Anthropic's claude-for-legal repository, records an in-house team's conventions in these areas:

- Board or audit committee memo: format, tone and cadence
- Reserve memo: format and approver
- Outside counsel directives: email format, cadence and budget posture
- Privilege conventions
- Legal hold
- Escalation: channel norms and subject-line convention

Claude asks for a recent board memo (a redacted one is fine) and a sample reserve memo as seed documents it can read.